**Best use cases for calling tools from code**

*I need to check the health of 50 endpoints and report the failures. Is that what programmatic tool calling is for? What else suits it?*

That is a strong fit. Programmatic tool calling on the Claude API lets Claude invoke your tools from a script in a code execution container, using tool version `code_execution_20260120` or later. It works especially well for three kinds of workload:

- Fan-out or parallel operations over many items, such as your 50 endpoints or a lookup of 20 records.
- Big tool results that code can filter, aggregate or summarize before anything reaches Claude's context.
- Agentic search and retrieval, in which repeated querying and result filtering make up most of the work.